**How should I lay out the native class that receives SDK callbacks and passes them on to my managed C++/CLI wrapper?**

The Zoom plugin's UI Integration Guide for Zoom Video SDK Windows uses a native handler that implements the SDK's callback interface. Its header forward-declares the managed `ref class`, and its constructor stores the wrapper in a `gcroot` member, a GC-safe reference. The SDK invokes the callback on a background thread. Each callback copies the member into a local handle, checks for null, and only then calls the wrapper.

```cpp
#include <vcclr.h>
namespace MyLibraryWrapper { ref class ManagedWrapper; }

class NativeEventHandler : public INativeEventListener {
private:
    gcroot<MyLibraryWrapper::ManagedWrapper^> m_managed;

public:
    NativeEventHandler(MyLibraryWrapper::ManagedWrapper^ wrapper) 
        : m_managed(wrapper) {}

    void onEvent(int eventCode, const wchar_t* message) override {
        MyLibraryWrapper::ManagedWrapper^ wrapper = m_managed;
        if (wrapper) {
            wrapper->FireManagedEvent(eventCode, gcnew String(message));
        }
    }
};
```